Ravi's orchestration server, built on the Model Context Protocol (MCP), keeps reimplementing tools that the user's client already reaches through other servers. He wished his server could ask the client what it has and call those directly.

SEP-1577, Sampling With Tools, created 2025-09-30, considered this as a possible follow-up. Clients would expose tools that servers can list and call, so a client could forward other servers' tools, perhaps namespaced, for use in the server's tool loop. The SEP observed that this blurs client and server roles toward peer-to-peer, where a client could even ask a server for sampling (a model completion). The protocol layer would be symmetric while the transport stayed directional; over HTTP, the direction of POST requests would still matter. It was out of scope, so Ravi gets none of it from SEP-1577.